A code-review service adds a model to its self-hosted Claude Managed Agents server. Some of its agents specify how hard the model should work and others say nothing, and the developer wants both cases defined.

Three fields of the model's `models.settings` entry, which describes the model in the server's catalog, handle this:

- `effort_supported` says whether the model accepts an effort level.
- `effort_levels` lists the levels it accepts, chosen from `low`, `medium`, `high`, `xhigh` and `max`.
- `effort_default` is the level for a session whose agent names none, and it must appear in `effort_levels`.

Setting `effort_supported: true` brings two conditions. A model without built-in levels needs `effort_levels`, and a model without a built-in default needs `effort_default`. If the added model lacks both, the developer supplies all three fields.